Money is tight at a small nonprofit whose grant-writing agent searches funder databases. The volunteer developer wants staff to keep chatting with the agent during searches. His plan is to launch sessions first and put a spending cap on any session that looks expensive.

That plan doesn't work in Claude Managed Agents (beta, header `managed-agents-2026-04-01`). The feature he needs is async tools, enabled with `async_tools` set to `{"type": "enabled"}`, which lets the agent keep working while tool calls run. Turning it on can add runtime and token costs.

The way to limit that cost is a session budget, and it must be set in the same request that creates the session, because a budget can't be added later. The budget's amount is in cents, so "500" is $5. He decides the limit up front and sends it alongside `async_tools`.